`CRAWL.md`, the state Medicaid policy crawl instructions in the fraud-detection skill of Anthropic's healthcare plugin, lists common name patterns to expect when looking for a state's provider-policy index. Four are paired with a state code: `eMedNY` (NY), `TMHP` (TX), `Medi-Cal` (CA) and `AHCA` (FL). Five more appear without one: `HHSC`, `DMAS`, `MassHealth`, `TennCare` and `AHCCCS`.